**Legacy settings that still run: the harder case to spot**

A legacy setting that still runs is an old Claude request option that current models continue to accept. The period-correct form of a legacy thinking configuration is an example: it works everywhere, and it inflates cost rather than crashing. That outcome is worse than a rejection. A refused request has to be fixed before work continues, while an accepted one gives the developer no forced signal that spend has gone up.